**Q: We run Opus 5.5 at medium effort on the Claude API. If we keep medium and drop to Sonnet 5.5 or Haiku 5.5, what do we gain and lose?**

One data point is the Claude Cookbook latency eval of a desk agent, published November 2, 2026. The Opus 5.5 medium baseline was 98.4% correct with a p50 (median task time) of 6.2s.

At medium effort with adaptive thinking, Sonnet 5.5 cut the median by 2.7 seconds to 3.5s, and accuracy fell 3.9 points. Haiku 5.5 cut it by 2.2 seconds to 4.0s, and accuracy fell 2.4 points. The saved time came out of quality. Sonnet 5.5 beat Haiku 5.5 on time because it wrote far fewer output tokens, 870 per task against 2,492. Run the same comparison on your own eval before switching.